**Q: I assumed "third-party mode" always meant someone other than Anthropic handles inference. What happens if I just point it at Anthropic's own API?**

That assumption is too narrow. The Anthropic API, also called the Claude API, is one of the providers you can configure for Claude Desktop on third-party (3P) mode. When you choose it, inference billing and data terms fall under your Anthropic agreement, and Anthropic processes the conversation data under that same agreement. This follows the general rule for 3P mode, which is that the configured provider bills inference and its agreement applies. In this setup the provider is Anthropic, so your Anthropic agreement is the one to read for both cost and data questions.